**Can I tell plan-payroll to "just run payroll" and skip the forecast?**

The skill is written to refuse that shortcut. In Anthropic's Small Business plugin, plan-payroll tells Claude not to skip Step 1, the cash check done by `cash-flow-snapshot`, merely because the owner asked to "just run payroll." Two reasons are given: the check takes thirty seconds, and it is the reason the chain exists. The forecast also isn't repeated later. When Step 3 invokes `payroll-prep` to stage the run, Claude is forbidden to recompute it and carries the Step 1 result forward, so the owner works from one set of cash numbers that came from one place.